**Q: Since I started letting students use AI, I'm buried in drafts and chat logs. I can't read it all. How are teachers supposed to keep up?**

Claude Academy's Teaching AI Fluency course acknowledges the problem: AI-enhanced assignments generate an increased volume of content, and managing it takes a strategic approach. The lesson "Designing assignments for AI Fluency" gives four practical strategies. You can use detailed rubrics, put more emphasis on peer review, conduct lightning round conferences, and sample student work selectively. Workload also comes up at the design stage, since the lesson's "Assignment Architecture" exercise tells you to make sure the assignment is manageable for your students and for you.